The `anthropic-version` header is an optional string header on the Claude API's Retrieve a Telemetry Destination endpoint, `GET /v1/organizations/telemetry_destinations/{destination_id}`. Example requests for this endpoint on the Claude API, on Claude Platform on AWS, and on Google Cloud (Anthropic managed) all send it with the value `2026-10-21`. In curl, the header is written like this:

```bash
-H 'anthropic-version: 2026-10-21'
```